You've upgraded, decided to go back, and found that the old release of self-hosted Claude Managed Agents won't accept the migrated database. The way forward is to substitute a backup for that database and bring up the release that the backup came from. Expect to give up all client writes dating from the start of the backup onward. The procedure that does this is called restoring a database backup.